**Q: Standups with MeisterTask and an AI assistant: possible?**

According to MeisterTask's listing in the Claude marketplace, yes. An AI assistant that has been authorized through the MeisterTask MCP server, the connector between a MeisterTask workspace and the assistant, can run daily standups and weekly reviews. It does this by summarizing three categories of work: items that are overdue, items that are due, and items that were recently completed. The summary draws on work across the user's projects, so a standup or review is not confined to one project.